**`github`, `git`, and `url` marketplace sources in Claude Code**

The `source` object of a Claude Code marketplace entry has a `source` field naming its type, and several types exist. Three of them are `github`, which takes a `repo` such as `your-org/your-marketplace`; `git`, which takes a `url` and suits GitLab or an internal host; and `url`, which takes the address of a hosted `marketplace.json`. A `github` source looks like this:

```json
{ "source": "github", "repo": "your-org/your-marketplace" }
```